To work out which terms govern data sent to Claude via Microsoft Foundry, look at two companies. Microsoft's terms apply to your use of Foundry, and Anthropic's data use terms apply to the calls. On the Anthropic side, the right document depends on your contract. If you have negotiated an agreement with Anthropic and it covers Foundry, read that one. Otherwise, the documents to read are Anthropic's Commercial Terms of Service and its Data Processing Addendum.